**Why a user cannot spend past the organization's cap**

No user on a Claude Enterprise plan can go beyond the spend limit set for the whole organization. Suppose the org-level limit is $10,000. Once consumption reaches that amount, all accounts lose access, whatever group or individual limits were set beneath it. This behavior comes from the hierarchical design of Claude Enterprise spend controls, in which the organization level sits above the group level and the individual level. The limits are said to cascade.